**Q: When my server returns `403 insufficient_scope`, I'd like the MCP Inspector to fail instead of sending me through authorization again. Possible? And does it do DPoP?**

Both are per-server settings in the catalog entry. `oauth.onInsufficientScope` is the step-up policy for a `403 insufficient_scope` response, and it takes two values: `reauthorize`, the default, and `throw`. Set it to `throw` for the behavior you describe.

For DPoP, set `oauth.dpop` to `true` and the Inspector requests DPoP-bound tokens. The default is `false`, and only `true` is written to the file, so an entry with no `oauth.dpop` field does not request DPoP-bound tokens.